**Q: I figured web fetch needed a 5-series model, and we haven't left Claude 4 yet. Are we stuck?**

You aren't, provided your model is one of the six 4-series models that Claude's web fetch tool supports: `claude-opus-4-8`, `claude-opus-4-7`, `claude-opus-4-6`, `claude-sonnet-4-6`, `claude-opus-4-5-20251101` and `claude-haiku-4-5-20251001`.

The line to watch is dynamic filtering, where Claude writes and runs code to filter fetched content before it reaches the context window. That capability is available with Claude 4.6 and later models, which covers the first four IDs above. The two 4.5 models, `claude-opus-4-5-20251101` and `claude-haiku-4-5-20251001`, can use web fetch but do not get dynamic filtering.